# Troubleshooting: no approval appears after marking a customer for Enterprise Frontier Safeguards

**Symptom.** You marked a customer's user profile as eligible for Enterprise Frontier Safeguards (EFS), and the Claude Console shows no sign of approval.

**Cause.** The Console displays **Pending** or **Rejected**, but it displays nothing for an approval. Anthropic usually decides within seconds, so the decision may already exist. A mark is no guarantee of approval, since Anthropic can still decline a customer you marked.

**Diagnosis.** Retrieve the user profile with `GET /v1/user_profiles/{id}` and read `programs.efs`, which is `Programs.Efs` in the C# and Go SDKs. In the Python SDK, with the stored user profile ID in `profile_id`:

```python
client = anthropic.Anthropic()

profile = client.user_profiles.retrieve(profile_id)

print(profile.programs)
```

**Reading the result.**

- **`programs.efs` is `null`.** The customer has no EFS status. Python and Rust show this as `None`, Ruby as `nil` and Java as `Optional.empty()`.
- **`programs.efs.status` is `pending`.** Anthropic hasn't decided. Keep the customer's requests out of the workspace with EFS on, and check again later.
- **`programs.efs.status` is `active`.** The customer is approved. Continue only when two features, `storage` and `human_review_exemption`, are `active` as well.
- **`programs.efs.status` is `rejected`.** Approval was either declined or withdrawn. Treat this customer as a customer without EFS.

**A fix that doesn't work.** Marking a `rejected` profile a second time leaves the outcome unchanged.

In C# and Go, the status field is `Programs.Efs.Status`.